**I set `"policyHelper": "/usr/local/bin/claude-policy"` and Claude Code starts fine, but the helper never runs. Shouldn't that have worked, or at least blocked startup?**

Neither. A bare path string is an invalid value, because `policyHelper` must be an object:

```json
{
  "policyHelper": {
    "path": "/usr/local/bin/claude-policy"
  }
}
```

Claude Code reports an invalid `policyHelper` value as a dropped entry, then starts the session on the remaining managed settings with no helper. A `timeoutMs` below its minimum of `1000` milliseconds is treated the same way.

This is separate from a failed helper run, which makes Claude Code refuse to start. With an invalid value, sessions open without the policy your helper would have computed, so look for the dropped entry after you deploy.